**Q: I only started building with Claude recently. I assume Code with Claude is aimed at experts and would be over my head. Is that right?**

No, newcomers are part of the intended audience. Anthropic designed Code with Claude, its series of developer events, for software developers, engineers and technical leaders who are building with AI. The sessions are tailored to different levels, and Anthropic names both ends of the range: people just getting started with Claude and experienced builders. The audience is defined by building with AI in one of those technical roles, and long experience with Claude is not part of that description.